**Lookup table: matching a question about Claude Enterprise usage to its data source**

| Question | Where to look |
| --- | --- |
| Who signed in, created a chat, uploaded a file, changed a project or took an administrative action, and when? | Compliance API Activity Feed |
| What did the chat's messages or the uploaded file say? | Compliance API chat, message and file endpoints |
| Which files did Claude handle in a Cowork or Claude Code session, and what did it generate? | Compliance API session transcripts |
| How many tokens were used, and what did they cost? | Claude Enterprise Analytics API |
| What is happening in Cowork or Claude Code right now? | OpenTelemetry (OTEL) logging |

**Rows 1 and 2.** The Activity Feed tracks resource events and never captures prompt text or model responses. Message bodies and file contents require a Compliance Access Key with `read:compliance_user_data`.

**Row 3.** Inspect the tool calls. File names and text file contents surface in tool-call inputs and outputs, and generated artifact content is inside tool-call inputs. Skill content shows up in remote (cloud) transcripts. In local (on-machine) transcripts, it shows up when the client sends it as message content, and it looks like any other user text.

**Row 4.** Neither local nor remote transcripts report token usage, cost or latency.

**Row 5.** OTEL streams per-event telemetry to your own infrastructure while activity occurs; the Compliance API serves per-session transcripts, retained by Anthropic, after the fact. Prompts and responses can be captured through OTEL too, yet Anthropic's recommendation for Cowork and Claude Code session content is the Compliance API. Shared organization and user identifiers let you join OTEL events to Compliance API records.